The saas-msa-review skill in the commercial-legal plugin of Anthropic's claude-for-legal repository treats subprocessors as a data protection issue that is also SaaS-specific, because the subprocessor list changes over the life of the subscription. Claude compares three elements with the team's playbook: the current list (published, on request, unavailable), change notification (an advance notice period, or none), and objection rights (blocking, notice-and-terminate, notice-only, none).